**Questions from new admins on Claude Team and Enterprise plans**

*What can an Organization Admin do, and what needs an Owner?*
Managing members in Organization settings > Members is open to Organization Admins. Access to Organization settings > Billing belongs to Owners and Primary Owners alone.

*How do I invite a whole channel without typing addresses?*
Share the invite link, which Admins and above can generate. Copy it from Organization settings > Organization and access, then post it in Slack, an email thread or a team wiki. Organizations with single sign-on (SSO) don't have invite links, and non-SSO Enterprise plans must enable them first.

*What seat do people get when they use the link?*
They are placed in the lowest available seat tier. If none are available, they default to a standard seat.

*The link was posted in the wrong place. How do I stop it from working?*
You have two options. Disabling the link, which admins can do at any time, invalidates all existing links immediately. Regenerating it invalidates the previous link and gives you a new one to share.

*How do I take someone off the team?*
In Organization settings > Members, click the menu button to the right of their entry and select "Remove from team."

*I'm an Owner. Can I remove myself?*
No. Owners and Primary Owners have to be removed by another Owner or Primary Owner.

*We cancelled our Team plan and the removal option is gone. Is that an error?*
No. Once a Team plan is cancelled, members can no longer be removed from Organization settings > Members.